`--documents` is one of two modes of the chronology skill in the litigation-legal plugin of Anthropic's anthropics/claude-for-legal repository. It is the default for firm associates and paralegals, and it focuses on production documents. The mode reads the case theory from the plugin's configuration, then extracts events from an eDiscovery export, a custodial file set or a Bates-numbered production. Its output is production-centric: it sets out what the documents show, with Bates citations, tagged according to the case theory.